A marketing coordinator at a furniture retailer is asked in a morning meeting how many repeat customers the company had last quarter. She knows the answer is somewhere in the company's data, but she does not write database queries, and she expects her manager to ask where any figure came from.

Analytics Agent, a plugin listed in the Claude marketplace, is made for this kind of request. The user asks a question about their data in plain English, so the coordinator can type her question much as it was put to her. The plugin returns three things: the number, how it is calculated, and what it is based on. When her manager asks about the figure, she has the method and its basis to show alongside it. The plugin's marketplace page has an "Add to Claude" button.